To make NVIDIA OpenShell work on Docker Desktop, where version 0.1.2's sandbox supervisors looked for the gateway on the Linux VM's loopback, the openshell-policy project in Anthropic's claude-quickstarts repository moves both the gateway and its tooling into containers. The gateway is given host networking with `network_mode: host`. Since a gateway on the VM's host network is out of the Mac's reach, an ops container next to it runs the CLI, prover and agentpolicy. The gateway setting lives in `stack/openshell/docker-compose.yml`, and the ops container is `scripts/ops`.